An independent consultant has built a Claude add-on for running project retrospectives and wants to give it to several client companies. Her instructions mention Jira throughout, but her clients track work in different products.

The create-cowork-plugin skill in Anthropic's knowledge-work-plugins repository describes a pattern for this case. When a Claude Cowork plugin is intended to be shared outside the author's company, some parts may need adapting to individual users. The plugin can refer to external tools by category rather than by specific product, for example "project tracker" instead of "Jira". Spots that need customization are written in generic language and marked with two tilde characters:

```
create an issue in ~~project tracker
```

The consultant replaces each Jira mention with `~~project tracker`, which flags the place where each client's own tool belongs. If tool categories are used, the skill also calls for a `CONNECTORS.md` file at the plugin root to explain them.